Spend limits in Claude Enterprise are caps used to manage how much an organization consumes. They are available on self-serve and sales-assisted plans alike and are configured in Organization settings > Usage. Three kinds of members can set them: Owners, Primary Owners, and anyone holding a custom role with the Billing permission set to "Can manage".